Drawing a system diagram for a bike-rental app, a developer annotates each external API route with a note on how it handles data. The app's maintenance-report agent executes its scripts on the company's own servers, and he needs to know which Claude routes share the same note.

That agent uses Claude Managed Agents self-hosted sandboxes (beta), where your own worker process runs the tool calls. The feature's data handling rules apply to three endpoints:

* `/v1/agents`
* `/v1/sessions`
* `/v1/environments`

All three get the same annotation. They are not eligible for zero data retention (ZDR), except for self-hosted Managed Agents under Legacy ZDR, and they are not eligible for HIPAA. He can add that sessions are stateful resources whose transcripts persist until you delete them.